**I'm new to this and usually have to wait for someone to pull survey numbers for me. What can I actually do with the Morning Consult plugin once it's added to Claude?**

According to its Claude Marketplace listing, the Morning Consult plugin gives direct, on-demand answers without waiting for manual data pulls, which is the delay you describe. The listing names three kinds of work that users can do. They can analyze trends, and they can compare markets and consumer groups. They can also layer Morning Consult insights with internal data, provided that the internal data is available in their AI environment. These are the listing's own claims about the plugin.